A nonprofit's grants officer needs totals by donor and region, counts of gifts above a threshold, and average gift size per campaign. Her workbook does this with array formulas, and Excel pauses every time Claude for M365 edits a cell.

When she asks Claude for M365 to build or rewrite these summaries, she should request SUMIFS for the conditional totals, COUNTIFS for the conditional counts, and AVERAGEIFS for the conditional averages. These functions calculate much faster than array formulas. A request such as "Rewrite the donor summary using SUMIFS, COUNTIFS, and AVERAGEIFS instead of array formulas" does the job. Lighter formulas cut the time Office spends on each step, and Claude waits for Office to finish every step it sends.